A curriculum editor opens the data file for a generated reading lesson and finds the closing question, but the rules for judging student answers are not stored beside it. That separation follows the English language arts mapping in Anthropic's `k12-lesson-plan-creation` skill (GitHub repository anthropics/k12-teacher-skills). In `lesson.json`, the exit ticket, the one-item check that ends the lesson, is registered as `shared.exit_ticket` with two fields:

```
{student: <prompt>, teacher?: <collection note>}
```

The `student` field is the prompt, and the optional `teacher` field is a collection note. The sort criteria live elsewhere, in a `cards` block placed in the lesson plan after the exit ticket has been pulled in. The editor should look there, and the skill points to `example_lesson.json` as the model for this placement.